No setting lets a developer enlarge or shrink the thinking budget of an agent built on a Claude 4.5 model in Claude's Managed Agents. The service picks a fixed budget and enables thinking without being asked. What it enables is manual thinking, the budget-based mode known on the Messages API as extended thinking (`thinking.type: "enabled"` with `budget_tokens`). A developer-set budget is a Messages API capability; in Managed Agents, use effort on the agent's model. Agents on models newer than Claude 4.5 run with adaptive thinking and not this fixed budget.